**Populating a model dropdown for large jobs**

An internal console at a ticketing startup lets engineers pick a model for each agent. Some of those agents will write programs that run many other agents, and the console's developer wants the dropdown limited to valid choices.

Those programs are workflows in Claude Managed Agents, and executing one is a workflow run, a beta feature. The supported models are:

- **Fable:** `claude-fable-5-2`, `claude-fable-5-1`, `claude-fable-5`
- **Mythos:** `claude-mythos-5-2`, `claude-mythos-5-1`, `claude-mythos-5`, `claude-mythos-preview`
- **Opus:** `claude-opus-5-6`, `claude-opus-5-5`, `claude-opus-5`, `claude-opus-4-8`, `claude-opus-4-7`, `claude-opus-4-6`, `claude-opus-4-5-20251101`
- **Sonnet:** `claude-sonnet-5-6`, `claude-sonnet-5-5`, `claude-sonnet-5`, `claude-sonnet-4-6`
- **Haiku:** `claude-haiku-5-5`, `claude-haiku-4-5-20251001`

That makes twenty entries across five families. Two IDs carry a date suffix, `claude-opus-4-5-20251101` and `claude-haiku-4-5-20251001`, and the dropdown should copy them in full.